# Tool Reference: The 21 Tools of the ZoomInfo Connector for Claude

The ZoomInfo connector, listed in the Claude marketplace, offers 21 tools. They are sorted here into four groups.

## Search and enrichment (5 tools)

These cover contacts and companies.

- `search_contacts`
- `enrich_contact`
- `search_companies`
- `enrich_company`
- `enrich_company_signals`

The two search tools use plural nouns, while `enrich_contact` and `enrich_company` use the singular. Companies have a second enrichment tool, `enrich_company_signals`, and contacts have no tool with a matching name.

## Research and recommendations (6 tools)

- `account_research`
- `contact_research`
- `conversation_intelligence`
- `get_recommended_contacts`
- `find_similar_contacts`
- `find_similar_companies`

Both accounts and contacts have a research tool, and both contacts and companies have a "find similar" tool.

## Audiences, engagements and go-to-market context (5 tools)

GTM in these names stands for go-to-market.

- `browse_audiences`
- `get_audience`
- `browse_engagements`
- `get_gtm_context`
- `update_gtm_context`

The two context tools form a get-and-update pair, and `update_gtm_context` is the only one of the 21 names that begins with `update`.

## Scoops, news, intent and others (5 tools)

- `search_scoops`
- `search_news`
- `search_intent_signals`
- `lookup`
- `submit_feedback`

## Checking the count

Five, six, five and five add up to 21. Five of the names begin with `search_`: `search_contacts`, `search_companies`, `search_scoops`, `search_news` and `search_intent_signals`.